**Why Claude may see a smaller copy of a tool's image**

The picture Claude looks at in a Claude Code conversation can have lower resolution or heavier compression than the one a connected tool sent. The model has image size limits, and the inline copy may be shrunk or compressed to stay inside them. Four formats are displayed to Claude inline this way: PNG, JPEG, GIF, and WebP. This is how Claude Code handles images returned in Model Context Protocol (MCP) tool results.